**A definition nobody had at the start**

Some tool definitions only become known after a conversation is under way. Writing such a definition into the existing tool list would invalidate the thinking blocks that Claude Fable 5.1 already minted, because preserved thinking on the Claude API compares tools by their full definitions. An append-only route leaves those blocks valid: the harness appends a `tool_addition` that holds the new definition, a form available under the `inline-tools-2026-09-15` beta.